Shapes MCP, the connector in the Shapes plugin that gives Claude access to live HR data, includes five performance review tools. As named in the Claude Marketplace listing, they are `get_performance_review_cycles`, `get_performance_review_participants`, `get_performance_review_reviewers`, `performance_review_cycle_insights` and `performance_review_participation_insights`. Three of these names begin with `get_`, and the other two end in `_insights`.